**`policy_attestations` on beta user profiles**

`policy_attestations` is a field of beta user profiles that the Anthropic Python SDK added in version 2.18.0 (2026-12-07). As of that release, reading or writing it required the caller to pass the beta value `platform-efs-attestation-2026-11-05`. Each value in the field was either an object or null, and null withdrew that attestation. The eligibility list methods differed in that they sent this beta value themselves.